Zoom Windows Meeting SDK v6.7.2.26830 is the version on which the Zoom plugin's "Common Issues & Troubleshooting Checklist" is based, as its "Last Updated" line states. The checklist, part of the partner-built Zoom plugin in the GitHub repository anthropics/knowledge-work-plugins, also tells developers to verify their own SDK version when an issue persists. Its stated reason is that "Different versions have different requirements". This check is the third of its five fallback steps.